# Worked example: a weekly digest agent on Claude Managed Agents

A founder wants a Claude Managed Agents agent to summarize Notion pages every Monday and remember what it already covered. The shapes come from the CMA API reference in Anthropic's launch-your-agent skill.

**Memory.** She creates a store with `POST /v1/memory_stores`, giving it a `name` and a `description` that the agent will see, and seeds it through `POST /v1/memory_stores/$MEMSTORE_ID/memories` with `{"path":"/context.md","content":"..."}`. Once attached, it is mounted under `/mnt/memory/<store-name-slug>/`, and the resource's `mount_path` gives the exact location.

**Credential.** She creates a vault with `POST /v1/vaults` and a `display_name`, then posts to `/v1/vaults/$VAULT_ID/credentials`. Of the three `auth` types shown (`static_bearer`, `mcp_oauth` and `environment_variable`), she picks the last. Vault secrets are write-only.

```json
{"auth":{"type":"environment_variable","secret_name":"NOTION_API_KEY","secret_value":"...",
 "networking":{"type":"limited","allowed_hosts":["api.notion.com"]}}}
```

**Deployment.** She sends this body to `POST /v1/deployments?beta=true`:

```json
{
  "name": "Weekly digest",
  "agent": "...",
  "environment_id": "...",
  "initial_events": [{"type":"user.message","content":[{"type":"text","text":"Summarize the last 7 days as of this run."}]}],
  "schedule": {"type": "cron", "expression": "0 7 * * 1", "timezone": "America/Los_Angeles"},
  "vault_ids": ["..."],
  "resources": [{"type":"memory_store","memory_store_id":"memstore_...","access":"read_write","instructions":"..."}],
  "budget": {"type":"limit","max_list_cost":{"amount":"200","currency":"USD"}}
}
```

The `amount` is whole US cents written as a string, so `"200"` means $2.00. On a deployment the cap applies to each run separately. For an ordinary session the same hard cap can be set only at creation; it is priced at public list rates, and the request in flight can overshoot it. She confirms the timing from `schedule.upcoming_runs_at` in the response.